A team maintaining Claude API clients in Go, Java, PHP and Ruby expresses one intent, caching a tool's output for later calls, in four syntaxes when using the beta tool runner. The Ruby version assigns a hash to an appended result: `block[:cache_control] = {type: "ephemeral"}`. PHP adds an array entry to a hand-built result: `'cache_control' => ['type' => 'ephemeral']`. For Java, a builder makes the value, `BetaCacheControlEphemeral.builder().build()`, while Go gets it from a constructor, `anthropic.NewBetaCacheControlEphemeralParam()`. Those last two values belong on the text block inside the result. All four spellings produce the ephemeral `cache_control` marker used for prompt caching.